Priya manages people operations at a mid-sized firm, and every review season her colleagues stare at a blank page, trying to remember what they achieved months ago. She wants to know how another company helped staff draft their own assessments.

Airtree, a venture capital firm backing founders in Australia and New Zealand, described one approach in an interview with Anthropic. According to Partner Jackie Vullinghs, Airtree's Head of People created a detailed prompt for Claude Cowork, the tool that gives Claude access to local files and lets it complete tasks autonomously. The prompt helps staff write self-reviews. It works because Airtree tracks goals, metrics and one-on-ones in Notion alongside its performance framework. Cowork triangulates that context to form a view of performance, wins and areas for improvement, calibrated to the firm's frameworks and goals.